**The release channel toggle in `/config`**

`/config`, the Claude Code command for changing settings, gained a release channel toggle in version 2.1.3, released on January 9, 2026. The toggle offered two values, `stable` and `latest`. With this addition, a user could switch between the two release channels from inside the `/config` command in a Claude Code session.

```
/config
```